A change to the Google-managed data controls of a Google Cloud project is captured in the Claude Compliance API activity feed. The record identifies the affected project by its number in `gcp_project_number`, which is a string, and it can list the individual changes in an `updates` array that is optional. Among the results of `GET /v1/compliance/activities`, such a record has the type `platform_google_managed_project_data_controls_updated` and is a `PlatformGoogleManagedProjectDataControlsUpdated` object.